**Where XML tags are most useful**

XML tags in Claude prompts, such as `<sales_records>` wrapped around sales data, are most useful when a prompt includes large amounts of context or data. They are also particularly valuable in complex prompts, meaning ones that mix instructions, data, examples and other types of content. Twenty pages of sales records is a case of sheer volume, while a debugging request that combines code with documentation is a case of mixed content. Prompts with less inserted content can still gain clarity from tags.